**How large an improvement must be to count**

Deciding whether to keep an edit to a Claude-powered app requires a threshold, and a threshold inside run-to-run noise keeps or reverts changes largely by chance. A measure of that noise comes at no added effort when the app is re-scored without the edit as a no-change control: results that differ on the re-run estimate the same-environment flip rate. In eval hill-climbing, the keep gate is placed outside this noise floor.